Hana maintains the credits page for an internal tools group, where each piece of borrowed code is listed with its owner and terms. A colleague has built on the Claude Managed Agents assistant-ui quickstart from the anthropics/claude-quickstarts repository, and Hana needs the right entry for the interface code it bundles.

The quickstart's `components/NOTICE.md` gives it. The assistant-ui copy-in components, which are third-party files added into the app by the assistant-ui command, are distributed under the MIT license. The copyright line reads:

```
Copyright (c) 2025 AgentbaseAI Inc.
```

Hana's entry therefore names AgentbaseAI Inc. as the copyright holder, 2025 as the year and MIT as the license. It applies to `components/assistant-ui/`, `components/ui/`, `components/icons/`, `hooks/` and `lib/utils.ts`. The quickstart's own code follows the license at the repository root.